**How to write a context-aware slash command**

These steps follow the Dynamic Options Based on Context pattern from the interactive-commands reference in the plugin-dev command-development skill (anthropics/claude-plugins-official). The result is a Claude Code slash command whose questions, asked through the AskUserQuestion tool, adapt to the project.

**1. Declare the tools.**

```markdown
---
description: Context-aware questions
allowed-tools: AskUserQuestion, Bash, Read
---
```

**2. Detect the current state first.** The example runs scripts inline, using the slash-command syntax for bash execution:

```markdown
Check existing configuration:
- Current language: !`detect-language.sh`
- Existing frameworks: !`detect-frameworks.sh`
- Available tools: !`check-tools.sh`
```

**3. Branch on the detected language.** When the language is Python, the example asks:

```markdown
Question: "Which Python tools should we configure?"
Options:
  - Type Hints (mypy for type checking)
  - Black (Code formatting)
  - Pylint (Linting and style)
```

A TypeScript project is asked "Which TypeScript features should we enable?" instead. Its options are Strict Mode (maximum type safety), Decorators (experimental decorator support) and Path Mapping (module path aliases).

**4. Verify the answers.** The reference's general error-handling advice is to check the responses after calling AskUserQuestion. Should they come back empty or invalid, the command tells the user "Something went wrong gathering responses." It invites the user to try again or provide configuration manually, shows an alternative approach and then exits. Where the answers look correct, the command goes on to process them as expected.